A Claude request can fail because the API returned an error, because an HTTP error status came back, or because the transport broke. The `anthropic` SDK's OpenTelemetry spans (beta) mark a call that raised with status ERROR, while a call that returned gets OK. The cause is recorded as an API error type like `overloaded_error` or `rate_limit_error`, as an HTTP status like `502`, or as `connection_error` or `client_timeout_error` when transport failed. All of these values appear in the span attribute `error.type`.